The full viewer, `build-report.mjs`, is the richer of the Claude API skill's two eval report builders. Its per-case table is sortable and shows every metric's score along with side-channel columns. Transcripts open on click, with tool calls and attachments rendered, and the report adds per-round diffs and trend charts. Expect it to be missing in most setups, because neither the script nor its `lib/` directory is extracted with the skill.